**Handoff checklist: engineer to Owner in a Claude Enterprise MCP tunnel check**

Use this checklist when a step of the response to a compromised MCP tunnel tells you to check your tunnels. The item being handed off is a list of certificate authority (CA) fingerprints that should appear on a tunnel.

**Before anyone starts**

- Ask whether an Owner's account could be compromised. If so, secure it first.
- Write down every active tunnel, because each one gets checked.

**Engineer who runs the tunnel stack**

- Name every install of the tunnel. Count the stopped ones, and count separately any that share a cluster or host.
- Print each install's CA fingerprint, pointing the command at the right install:

| Deployment | What to use for each install |
| --- | --- |
| Helm | Its own name and cluster context |
| Docker Compose | Its own deployment directory |

**Engineer, with the Owner's help**

- Consider CAs that a proxy might still serve beyond the printed ones. These are often old CAs, but a rollback reverses the direction. If you went back to the old CA after trying a new one, and some proxy might still serve a certificate from the new CA, put the new CA's fingerprint on the list. Proxies on added hosts count here.
- Give the finished list to the Owner.

**Owner (Owner or Primary Owner)**

- Open the tunnel's page and compare **Certificates** with the engineer's list.
- Check each token on the tunnel.

The division matches what each person works with: the engineer runs commands in the clusters and hosts to establish which CAs should be there, and the Owner compares that result with what the tunnel's page shows.